The Anthropic Java SDK is the client library that lets applications written in Java call the Claude API. Requests are assembled with the builder pattern: a developer calls a `builder()` method, chains setters for each value, and finishes with `build()`. `MessageCreateParams.builder()` is one such entry point, used for message requests. The library handles operations in two styles, synchronous and asynchronous, so an application can use either one.